**A credential warning during replay**

A warning that a capture carries a credential means the recorded file holds more than the request content a preserved-thinking diagnosis normally needs. Logging code that saves full HTTP requests can pick up `x-api-key` or `Authorization`, and neither should ever be stored. Only two things are read from a capture of Claude API traffic: the request body and the `anthropic-beta` header. The tool that reads them, and raises the warning, is `drop_block_probe.py`, the first-party probe that replays conversations to see whether `thinking` blocks are dropped.